A Claude Code session that is midway through a task but crowded with stale debugging or exploration can be slimmed down with little effort by letting Claude decide what mattered. The model writes a summary of the conversation, and that summary takes the place of the history. Some detail is lost, though Anthropic says Claude might be more thorough about capturing important learnings or files, and nothing has to be written by hand. The command is `/compact`, and it accepts steering instructions, as in `/compact focus on the auth refactor, drop the test debugging`.